Two teams at a regional airline both assume the other will supply the rule checker for employee prompts to Claude, and a project manager wonders whether Anthropic hosts one.

With Inference hooks, available to Claude Enterprise organizations, the checking component is called the AI security server. It is an HTTPS service, and it is run either by the airline itself or by the airline's security vendor. Anthropic's part is to send the conversation transcript to that server and wait for an allow or deny verdict before inference.

The work divides along these lines. Developers build the server that evaluates each request. Security and compliance teams use Inference hooks to have their data policies enforced inline, meaning a denied request never reaches the model. The manager's first decision is who operates the service: the airline's own developers or its vendor.